Marta runs a small pottery studio and has put off having a website for two years. She already plans her classes by talking with Claude and wonders whether the same conversation could produce a site that customers can actually visit.

WeInc, a connector listed in the Claude marketplace, makes and publishes real websites from a Claude chat. It serves any kind of business or project, so a pottery studio qualifies as readily as a shop or a charity. A site made this way can have a custom domain, a contact form and online booking, and its owner can make changes by chat.

Marta adds WeInc to Claude from its marketplace listing and signs in once with a WeInc account. From then on, her sites show right in the chat as picture cards.